**Q: How can Claude help a fund keep track of what it has promised different investors?**

Anthropic's guide "The AI investment firm" covers this as tracking investor obligations. Claude works from two kinds of document, side letters and limited partnership agreements (LPAs), and extracts their terms into an obligations matrix. The team then uses that matrix for three purposes: most-favored-nation elections, fee checks, and investor reporting. Claude's part is the extraction, and the team is the one that puts the matrix to use. The guide pairs this with agreement review, where Claude checks trading and deal agreements against the firm's playbook.